When a plan page made with the html-plan plugin (GitHub repository anthropics/claude-plugins-community) needs to show the request behind a change, it reproduces the requester's actual wording. Paraphrase is ruled out by the skill's blocks reference, and long requests are shortened by cutting text and marking the cut with `…`. Attributes including `via`, `from`, `at` and `href` accompany the words. The element that holds such a request is `doc-quote`:

```html
<doc-quote via="prompt" from="the user">add send later to the composer… it must never go out early</doc-quote>
```